**List Telemetry Destinations (Claude API)**

List Telemetry Destinations is an endpoint in the beta organization group of the Claude API reference, called as `GET /v1/organizations/telemetry_destinations`. It returns the telemetry destinations that belong to the organization, with the newest destination first. A caller can fetch every destination or narrow the result to those that cover particular workspaces by adding the optional `workspace_ids[]` query parameter. Anthropic's OpenTelemetry export guide explains destinations in more depth.